**Making sure the upgrade backup can be taken and restored**

A backup made during a self-hosted Claude Managed Agents upgrade depends on correct tooling on the upgrading machine. On Kubernetes, a dump tool whose major version differs from the database server's can produce a failed restore, so install `pg_dump` at the server's major version (16 or later) and test its connection. The backup commands also call an encryption tool, which is `age` at 1.4.0 or newer.